**I'm on a Team plan and had saved Fable 5.1 as my model in Claude Code. My understanding is that it won't move to the newer Fable until my organization allows it. Correct?**

Yes. Claude Code 2.1.321 changed saved Fable 5.1 model picks to move to `fable`, and the timing depends on the plan. Pro and Max picks move at once, while Team and Enterprise picks move once your organization allows it. The same release made Claude Fable 5.2 the default Fable model. If your pick has moved and you want Fable 5.1 again, switch back with:

```
/model claude-fable-5-1
```